The meaning of `accessed_at` depends on the type of Access Transparency event that carries it on the Claude Platform Compliance API Activity Feed. On `anthropic_access`, it is the time a person at Anthropic accessed the content. On `cmek_preserve`, it is the time the content was preserved. The separate `created_at` field gives the time Anthropic recorded the event. In this excerpt of a preservation event, the two are about three seconds apart:

```json
{
  "type": "cmek_preserve",
  "created_at": "2026-07-02T09:41:53.204118Z",
  "accessed_at": "2026-07-02T09:41:50.118764Z"
}
```